**Q: Life has gotten busy and I can't keep up with my MCP role anymore. Do I need a good excuse to resign, and what's the polite way to do it?**

No justification is required. SEP-2148 (MCP Contributor Ladder, created 2026-01-15) says that contributors to the Model Context Protocol project may step down from a role for any reason, and it calls doing so normal and healthy.

The process has three steps:

1. Notify the relevant leadership. Depending on your role, that is a Working Group (WG) Lead, an Interest Group (IG) Facilitator, a Maintainer or a Core Maintainer.
2. Help transition any ongoing work.
3. Move to emeritus status.

Emeritus status recognizes your past contributions and carries no ongoing responsibilities or privileges. You may return later with abbreviated re-onboarding.